**Should I raise `limit` to keep my bill down?**

*Our Claude Code usage export pages through results 20 records at a time, so it makes plenty of requests. Would bumping the page size save money?*

It wouldn't, because there is no charge to reduce. The Claude Code Analytics API, the Admin API endpoint at `/v1/organizations/usage_report/claude_code` that returns daily aggregated Claude Code metrics, is free to call. A day fetched in fifty pages costs the same as a day fetched in one: nothing.

You can still raise `limit` to cut round trips. It defaults to 20 records per page and accepts up to 1000:

```
https://api.anthropic.com/v1/organizations/usage_report/claude_code?starting_at=2025-09-08&limit=1000
```

The `estimated_cost` values inside the records describe the Claude Code usage being reported, and they aren't fees for your queries.